A bookkeeper for a furniture workshop has a ready-made contractor total from the accounting system, but she wants to see it rebuilt from the underlying paid invoices. The tax-season-organizer skill in Anthropic's small-business plugin has a second Xero read for year-end mode. When Xero's 1099 summary (`get_1099_report_summary`) is unavailable, or to cross-check it, the skill tells Claude to call `get_bills` with `include_line_items=true` and status `PAID`, grouped by `contact.name`. Bills coded to goods are excluded, and so are refunds and transfers. The workshop's lumber bills, if coded to goods, drop out, while a freelance designer's bills stay in. Each remaining bill is attributed to the year it was paid, not the year it was dated, because 1099 totals go by payment date.